# MCP servers and admin oversight in Claude for organizations

MCP is the abbreviation for Model Context Protocol, and MCP servers are servers that Claude can be connected to. Two entries in Anthropic's Claude changelog extend what organizations can do with them, and a third gives administrators a place to review security controls.

The first entry concerns location. Some MCP servers run inside an organization's private network. MCP tunnels connect Claude to those servers, and they are now generally available on Claude Enterprise.

The second entry concerns files, and it applies to a different product, Claude Desktop on third-party (3P). Users there can now send files to the HTTP servers among their managed MCP servers. Files travel in both directions, because users can also save the files that those servers return. The wording sets a condition worth remembering: the capability is stated for managed MCP servers, and among them for the HTTP servers.

The two entries answer different questions. MCP tunnels address how Claude reaches a server inside a private network, on Claude Enterprise. The file update addresses what a user can exchange with a managed HTTP server, in Claude Desktop on 3P.

The third entry returns to Claude Enterprise but leaves MCP aside. In the security center, Claude Enterprise admins can now review the security controls that apply to Claude in Excel, Word, PowerPoint, and Outlook. An Enterprise admin therefore has two items from this group to know: tunnels for private-network MCP servers, and the security center review for those four applications.